A Claude Console organization and a Claude Enterprise organization are separate organizations. That matters in Terraform because the Claude Tag API (beta) is available only to Claude Enterprise organizations, so the Anthropic provider block used for Claude Tag carries the Enterprise organization's ID. To manage the Console organization as well, use the provider's multiple identities feature and write one provider block for each organization.